A marina's berth-assignment program redraws slowly. The agent driving it with Claude's computer use tool clicks a tab and captures the screen before the new panel appears, and when a run goes wrong nobody can tell what was done.

Two small additions to the Python executor address this. Some applications need time to respond, so pause after acting. For troubleshooting, record every action:

```python
import logging
import time


def click_and_wait(x, y, wait_time=0.5):
    click_at(x, y)
    time.sleep(wait_time)  # Allow UI to update


def log_action(action_type, params, result):
    logging.info(f"Action: {action_type}, Params: {params}, Result: {result}")
```

Here `click_at` stands for the application's own click routine. `click_and_wait` sleeps for `wait_time`, 0.5 by default, so the interface can update, and callers can pass a larger value for sluggish screens. `log_action` stores the action type, its parameters and its result.